An IT technician has a cleanup script, written months ago, that calls `claude project purge`. After updating Claude Code he sees an unfamiliar notice in the script's output and wonders whether the step has broken.

It has not. Claude Code 2.1.288, released on October 2, 2026, renamed the command from `claude project purge` to `claude purge`. The old name kept working and printed a notice, which is the extra output he spotted.

To use the current name, he edits the line in his script from

```
claude project purge
```

to

```
claude purge
```

The shorter name arrived in 2.1.288, so before switching the script on every machine he can run `claude --version` on each to confirm that it has that version or a later one. Machines that are already updated accept either form.